When a human has to look at a tool call before it executes in Claude Managed Agents, the permission policy to place on that tool is `always_ask`. Tools from MCP servers, such as a GitHub, Linear or Slack server, get this treatment without extra configuration, because `mcp_toolset` defaults to `always_ask`. Other tools needing prior review have the policy set on them by the developer.